A logistics company runs a nightly script that summarizes delivery delays. Its platform team is trying Claude in that script through an official OpenAI SDK and has handed the developer a service account key that is scoped to the whole organization. She has changed the base URL to `https://api.anthropic.com/v1/` and chosen a Claude model, and asks whether anything else is needed.

One step remains. With the OpenAI SDK compatibility layer, which lets OpenAI SDK code call the Claude API, a personal key or service account key scoped to the organization must be accompanied by the `anthropic-workspace-id` header, used to select a workspace. The header belongs on every request, including each later call in the script.

Adding it to each call by hand is easy to forget. She can instead set `anthropic-workspace-id` once as a default header on the OpenAI client, so all of the summarization requests carry it.